**Resumable Messages on the Claude API**

Resumable Messages is a beta feature of the Claude API that lets a request pause before Claude finishes its turn, so that the turn can be resumed with a token. It uses the `resumption-2026-10-08` beta header, and the Claude SDK accepts the `resumption` parameter in its beta Messages methods:

```json
"resumption": { "type": "enabled" }
```

Once a request enables the feature, the Resumable Messages rules for SDK helpers, client tools, server tools and message threads apply. They replace the steps that those other features document for the same stop.